**Q: Who renews the server certificate after I install MCP tunnels with Helm? Should I set a calendar reminder?**

With programmatic access you don't need one. The Anthropic Helm chart includes a CronJob that runs daily and renews the server certificate as needed. Renewal happens locally: the job never calls the Tunnels API.

The CronJob runs under a ServiceAccount separate from the setup component's, with a name also derived from Helm's `fullname`. It needs only Kubernetes RBAC, and the chart grants that. As a result, your Workload Identity Federation rule does not have to cover this ServiceAccount. MCP tunnels on Claude Platform are in research preview.